**`canUseTool` and unsandboxed command requests**

`canUseTool` is the handler that a TypeScript Agent SDK application passes to `query()` to allow or deny tool calls, but it does not receive every request to run a command outside the sandbox. The model makes such a request by setting `dangerouslyDisableSandbox: true` in the tool input when `allowUnsandboxedCommands` is enabled. Claude Code evaluates permissions for these requests, and some skip the handler. One case is an allow rule like `Bash(curl *)`: when that rule approves the command, Claude Code skips `canUseTool`. Commands that run unsandboxed have full system access.